**Why a machine may lack the official plugin catalog**

Someone who has worked in Claude Code only through the VS Code extension won't have the official plugin marketplace registered yet, because the automatic registration is tied to the first interactive terminal session. Terminal users can be missing it too: registration is skipped or put off when a failed attempt is awaiting its retry, when a policy blocks the marketplace's source, or when `CLAUDE_CODE_DISABLE_OFFICIAL_MARKETPLACE_AUTOINSTALL` has been set. The marketplace that this step registers, the official catalog of installable plugins, is named `claude-plugins-official`.